**I keep seeing "blind teaser" in deal lingo. Does Anthropic's Investment Banking plugin have anything that writes one?**

Yes. The Investment Banking plugin, in Anthropic's GitHub repository anthropics/financial-services, includes a `/teaser [company]` command that drafts an anonymous one-page company teaser, also called a blind teaser. The command takes a company name as its argument, and its front matter shows both the purpose and the argument hint:

```yaml
---
description: Draft an anonymous one-page teaser
argument-hint: "[company name]"
---
```

The user types `/teaser` followed by the name of the company, and the result is a single-page teaser in which that company is anonymized. The plugin's README lists teasers among its deal materials, alongside CIMs (Confidential Information Memorandums), process letters and buyer lists.